**Declaring `tool_search_tool_bm25` with the Python SDK**

`tool_search_tool_bm25` names the natural language variant of tool search in the Claude API, and its type string is `tool_search_tool_bm25_20251119`. Tool search lets Claude 4.5 and later models discover tools on demand. In Python, the entry for the `tools` list reads:

```python
tools = [
    {"type": "tool_search_tool_bm25_20251119", "name": "tool_search_tool_bm25"},
]
```

Claude phrases each search in natural language and puts it in the `query` field of the call's input. The maximum query length is 500 characters.